**Giving Claude Tag sessions authenticated access to a service**

For Claude Tag sessions to send requests of any HTTP method to certain hosts and paths with a credential attached, the credential is stored on a Bundle those sessions use. Claude Tag then inserts it into the requests to those hosts and paths. When the environment is Anthropic-hosted, Claude's fetch tool is excluded from this, and so are GitHub API requests and Git operations on GitHub. The beta organization API stores the credential through Create Bundle Credential:

```
POST /v1/organizations/claude_tag/bundles/{bundle_id}/credentials
```